In the Claude for Manufacturing plugin from Anthropic, the design-space-explore skill sets a rule for missing measurements on generated CAD variants: "A property the model could not compute is absent, not zero." When Autodesk Fusion returns no mass reading for a variant, Claude treats that variant as unmeasured. It does not treat it as massless. The skill's reason is practical: a recorded mass of zero would win a lower-is-better weight criterion outright.